**Next**, in the link form of Anthropic's Verification Portal, brings up the setup for the one cloud account that you identified. You reach the form from https://portal.anthropic.com/linked-accounts by clicking **Link account**, then selecting your cloud and entering the account's ID. Run the displayed setup in that same account without altering it. Verification looks for precisely that setup.